A sales-training simulator lets a coach turn the pretend customer from friendly to skeptical in the middle of a practice call. The TypeScript backend currently rebuilds the top-level `system` text whenever the coach flips that switch, which changes a prefix the app had cached.

The Claude API's mid-conversation system message suits this better. The backend leaves `system` alone and appends the instruction to `messages`, so the cached prefix survives and the instruction keeps operator authority:

```typescript
messages: [
  ...history,
  { role: "user", content: traineeLine },
  { role: "system", content: "The customer is now skeptical about the price." },
],
```

Support depends on the model, and unsupported models return a 400. The entry has to come after a user message, or after an `assistant` message ending in server-tool use. It must be the final entry or have an `assistant` turn next, and it can never be `messages[0]`.